**Claude Code v2.1.210 and v2.1.260: permission rule warnings**

v2.1.210 is the Claude Code version from which path rules on `Write`, `NotebookEdit`, `MultiEdit`, and `Glob` draw the warning "is not matched by file permission checks". Before it, Claude Code accepted these permission rules without a warning. v2.1.260 marks a change in wording: earlier versions reported a rule with unmatched parentheses as `Mismatched parentheses`, while later ones report a missing parenthesis as a "Malformed Tool(content) rule".